# How to open a Managed Agents thread stream on Amazon Bedrock with curl

These steps connect to the Stream Session Thread Events endpoint of the Claude API's Managed Agents beta on Amazon Bedrock. Once connected, you receive the events of one thread in one session as server-sent events.

**1. Collect the two IDs.** The path `/anthropic/v1/sessions/{session_id}/threads/{thread_id}/stream` needs the session's unique identifier and the ID of the thread inside it that you want to follow. Each is a string. Put them in `SESSION_ID` and `THREAD_ID`.

**2. Set the AWS values.** The command reads `AWS_REGION`, `AWS_ACCESS_KEY_ID`, `AWS_SECRET_ACCESS_KEY` and `AWS_SESSION_TOKEN`.

**3. Send the GET request.**

```bash
curl https://bedrock.$AWS_REGION.amazonaws.com/anthropic/v1/sessions/$SESSION_ID/threads/$THREAD_ID/stream \
    -H 'anthropic-version: 2026-10-21' \
    -H 'anthropic-beta: managed-agents-2026-04-01' \
    --aws-sigv4 "aws:amz:$AWS_REGION:bedrock" \
    --user "$AWS_ACCESS_KEY_ID:$AWS_SECRET_ACCESS_KEY" \
    -H "x-amz-security-token: $AWS_SESSION_TOKEN"
```

## What each part does

The `--aws-sigv4` option has curl sign the request with AWS SigV4, and its value names the region and `bedrock`. The `--user` option supplies the access key ID and the secret access key joined by a colon. The session token travels separately, in the `x-amz-security-token` header.

The two Anthropic headers are both optional on this endpoint. `anthropic-version` is a string, set here to `2026-10-21`. `anthropic-beta` is an array of `AnthropicBeta` values, and this call passes one value, `managed-agents-2026-04-01`.